Multiplying a metered quantity of Claude Consumption Units (CCUs) by $0.01 USD gives a figure before tax, so 30,000 CCUs equal $300.00 with no tax counted. For a Claude in Microsoft Foundry customer, Azure Marketplace takes care of the tax, and for a Claude Platform on AWS customer, AWS Marketplace does. The arrangement on both platforms is described as pre-tax metering.